**Q: Quick one: to fetch my organization with the Anthropic Go SDK, where do I pass the org ID? And which params struct goes with it?**

You pass neither. The beta method `client.Beta.Organization.Get` in the Anthropic Go SDK accepts a `context.Context` as its only argument. It calls GET /v1/organizations/me, a path that ends in `me` and has no slot for an organization ID.

```go
org, err := client.Beta.Organization.Get(ctx)
```

The return values are `(*anthropic.BetaOrganization, error)`. This signature is shorter than those of getters such as `client.Beta.Tunnels.Get`, which needs an ID string and a params value. The service name is the singular `Organization`, although the URL uses the plural `organizations`.